Reading, editing and sending remain the reps' job on Anthropic's business development team, even though Claude generates the drafts. No message in that arrangement goes out without a person handling it. One of the team's reps, John Albert, turned the practice into a tip for other business development teams starting with Claude, telling them in August 2026 that a person should stay involved in every send.